**`end_turn` at thread level doesn't rule out a budget stop**

`end_turn` shows up on a thread's `session.thread_status_idle` event in Claude Managed Agents (beta) when the thread's final request completes its turn, even if that same request crossed the session's spend cap. The session itself still reports `budget_reached` in that case. Code that needs to know whether the budget paused the session should read the session-level `stop_reason`.